**What's in the report from the legal plugin's `/compliance-check`?**

The output template in Anthropic's Legal Productivity Plugin opens with a Summary giving a quick assessment: "Proceed", "Proceed with conditions" or "Requires further review". Six more parts follow:

- **Applicable Regulations and Policies**: each regulation or policy, its relevance and its key requirements.
- **Requirements**: a numbered table with a status of Met, Not Met or Unknown, plus the action needed.
- **Risk Areas**: each risk with a severity of High, Med or Low and a mitigation.
- **Recommended Actions**: listed in priority order, most important first.
- **Approvals Needed**: the approver, the reason and the status.
- **Further Review Recommended**: areas where outside counsel or specialist review is advised.